**Worked example: the multi-tool agent built for Claude in Microsoft Foundry**

Tool search, the MCP connector, web search, web fetch and structured outputs are five tool integrations available for Claude in Microsoft Foundry hosted on Azure. The webinar "Claude in Microsoft Foundry: Tool Integrations in Practice" demonstrates building one agent whose work runs through five actions.

**Choosing a tool.** The agent uses tool search to pick the right tool.

**Looking things up.** It searches the web.

**Reading a document.** It pulls in a document.

**Reaching an outside system.** It calls an external tool, and that call goes through the MCP connector.

**Returning the answer.** Its result is shaped with structured outputs.

The fourth action, the external call, connects to a question about data. For Claude in Microsoft Foundry hosted on Azure, the MCP connector's scoping is what controls which data leaves the customer's Azure environment. How that scoping works is one of the topics the webinar teaches alongside the build.

Configuration is part of the material as well. Beyond showing the agent, the webinar explains how each of the five integrations works, shows how to confirm that a setup is correct, and covers the setup checks that get all five tools running correctly on the first attempt.